# Worked example: a fork's pull request under Claude Approvals

An outside contributor opens a non-draft pull request from a fork. The repository uses Claude Approvals outside observe mode, and its policy includes Code Review. Priya, a maintainer with write access, picks it up.

**A bot tries first.** The team's GitHub App comments `@claude approvals rerun` from its bot account. Approvals can act on that comment: it starts an evaluation, in which classifiers can run and are billed. The bot's comment doesn't vouch for the fork's commit, however, and no classifier's answer counts until a maintainer vouches.

**Priya vouches.** She reads the change, copies the latest commit's full SHA, and posts a new comment that contains nothing but the command and the SHA:

```text
@claude approvals rerun <full SHA of the latest commit>
```

Approvals evaluates that commit again. Classifiers can run for it, and those runs are billed.

**She reruns one classifier.** Rerunning a single classifier on a fork's pull request requires that the latest commit be vouched for first, which is now done. She puts this alone on the first line of another new comment:

```text
@claude approvals rerun claude/code_review
```

**She approves.** Approval is separate from vouching. The comment `@claude approve` can count as her approval for the **Claude Approvals** check, and because the pull request comes from a fork, the commit's full SHA is required. The command must be the comment's only text:

```text
@claude approve <full SHA of the latest commit>
```